**Q: I'm new to all this and don't have an Intuit Accountant Suite account. Will it cost me to set one up so I can try the Claude connector?**

According to the Intuit Accountant Suite connector's listing in the Claude marketplace, creating the account is free. The exact wording is: "If you don’t have an Intuit Accountant Suite account, you can create one for free." That statement is about creating the Intuit Accountant Suite account. Before signing up, check that this is the right connector for you. It is built for accounting and bookkeeping firms that work on QuickBooks client books, and the listing tells people running a small business to use the Intuit QuickBooks connector instead.